**Q: SSRF hardening for the Claude Enterprise MCP tunnel, Helm install. Which key, and where?**

A: Use `upstream.allowed_ips`. In `values.yaml`, add an `upstream` key beside `routes` (so under `gateway.config`), and put an `allowed_ips` list beneath it. The list limits the addresses that the tunnel stack's proxy can reach.

To protect against server-side request forgery (SSRF), list the narrowest IPv4 ranges that still cover the servers you route to. With a route such as `search: http://10.0.12.7:9000`, that means a range drawn tightly around `10.0.12.7`.

Your list replaces the default private ranges instead of extending them. Go through every entry in `routes` and confirm that one of your ranges covers its server's address.